A game studio runs an in-house coding agent on its engine repository. Claude Fable 5.1 coordinates the work and passes side jobs, such as tracking down a shader bug, to helper agents. The tools programmer wants the coordinator to stay productive while those helpers are busy and needs to know what to build.

The coordinator is the lead agent and the helpers are subagents. Letting a Claude Fable 5.1 lead keep working while subagents run takes three pieces in the harness:

* A tool that starts a subagent and returns immediately.
* Delivery of each subagent's result to the lead in a later `user` message, once that result is ready.
* A separate tool that the lead can call to wait for a result.

On coding tasks, this arrangement lowers average time to completion, while quality, token usage, and cost remain similar.